**Q: If I add the MRPeasy plugin to Claude, can it change things in my ERP, like creating or editing orders?**

No. The MRPeasy plugin, listed in the Claude plugin marketplace, gives read-only access to your MRPeasy manufacturing ERP account. It reaches the account through MRPeasy's MCP server, and what it offers there is the ability to read data. Looking up a customer order or checking a purchase order falls within that scope. Creating or editing a record is a write action, and read-only access doesn't include writes, so changes to your MRPeasy data aren't something this plugin makes.